# Decision Guide: Which MCP Role Handles What Under SEP-932

SEP-932, the Specification Enhancement Proposal created on 2025-07-08, assigned responsibilities in the Model Context Protocol (MCP) project to four roles. This guide matches common questions to the role that the proposal named. Because SEP-932 is kept as a historical record of the accepted design, later changes are not reflected in these answers.

| Question | Role under SEP-932 |
| - | - |
| Who may file an issue, submit a pull request or join a discussion? | Any individual, as a Contributor |
| Who looks after one component, such as an SDK or the documentation? | Maintainers |
| Who may set up processes specific to a component? | Maintainers |
| Who appoints Maintainers? | Core Maintainers |
| Who is responsible for protocol evolution and project direction? | Core Maintainers |
| Who appoints or removes Core Maintainers? | Lead Maintainers |

**Entry requirements.** Becoming a Contributor takes no formal membership and no approval. Maintainers and Core Maintainers are appointed, and Core Maintainers are required to have a deep understanding of the MCP specification.

**Access.** Maintainers hold write/admin access to their own repositories. Lead Maintainers hold admin access to all infrastructure.

**Vetoes.** Two roles have veto power, and the scope differs. Core Maintainers, who meet bi-weekly for decisions, can veto a Maintainer's decision by majority vote. Lead Maintainers can veto any decision.

For a matter confined to one SDK or the documentation, the responsible people are that component's Maintainers. When the matter is how the protocol itself should evolve, responsibility lies with the Core Maintainers.